# What an off period changes in the Compliance API

The Compliance API records organization activity in the Activity Feed while it is enabled. In a standalone Claude Console organization that does not have Enterprise Frontier Safeguards, an organization admin can stop that recording by turning off the **Compliance API** toggle. The consequences differ for past events, for events during the pause, and for keys.

**Past events stay.** Disabling the Compliance API deletes nothing that was captured earlier. When the toggle goes back on, recording picks up again.

**Events during the pause are mostly lost.** Activity that wasn't recorded while the Compliance API was off cannot be recovered afterward, and re-enabling doesn't fill the gap. The pause has exceptions. For an organization enrolled in Access Transparency, Access Transparency events continue to be recorded throughout. The act of disabling is recorded as well. An off period in the feed is therefore not necessarily empty, and finding an Access Transparency event in that window does not show that ordinary recording was running.

**Keys created during the pause lack a scope.** An organization admin can create a Console Admin API key in Claude Console for Activity Feed access. That key is given `read:compliance_activities` only when its creation happens while the Compliance API is enabled for the organization. Suppose an admin turns the toggle off on Monday, creates a key on Tuesday and turns the toggle on again on Wednesday. The Tuesday key was created during the off period, so it doesn't have the scope. A key created after Wednesday's change does.